Two Strings and one Boolean make up the read-only values for a service account's workspace membership in the public beta Anthropic Terraform provider. The Boolean is `implicit`. The Strings are `created_by_actor_id` and `id`, and the schema describes the latter as the tagged service account ID. All three appear under the Read-Only heading in the schema of `anthropic_workspace_service_account`.